Should a bot take one combined sound stream or a separate stream for each speaker? Farid, a researcher studying turn-taking in group conversation, needs to know who said what. The Zoom plugin's Linux Video SDK session-join example, in the anthropics/knowledge-work-plugins repository, has two raw audio callbacks for these two cases.

```cpp
void BotDelegate::onMixedAudioRawDataReceived(AudioRawData* data_) {
    // Process mixed audio (all participants)
}

void BotDelegate::onOneWayAudioRawDataReceived(AudioRawData* data_, 
                                              IZoomVideoSDKUser* pUser) {
    // Process per-user audio
    // if (pUser) {
    //     printf("Audio from: %s\n", pUser->getUserName());
    // }
}
```

`onMixedAudioRawDataReceived` delivers mixed audio from all participants, with no user argument. `onOneWayAudioRawDataReceived` delivers per-user audio together with `pUser`, the user it came from, so Farid's processing belongs there. Neither callback contains active code in the example, and its subscription to raw audio is the optional `audio->subscribe()` call made after `startAudio()` succeeds.